# `claims` compared with `condition` in an Anthropic federation rule

The `anthropic_federation_rule` resource in the public-beta Anthropic Terraform provider applies only when a verified JWT satisfies the rule's `match` block. Two attributes of that block, `claims` and `condition`, both test the token's claims, and they differ in what they can express.

| | `match.claims` | `match.condition` |
|---|---|---|
| Type | Map of String | String |
| Form | `{claim: value}` pairs | A CEL expression over claims |
| Test | Exact match against top-level claims | Must evaluate to a boolean |
| Limit | Only string-valued claims can be matched | May reference only the `claims` variable |

A `claims` map suits a rule whose tests are all string equality, as in this fragment:

```terraform
match = {
  claims = {
    event_name = "push"
    ref        = "refs/heads/main"
  }
}
```

When a claim holds something other than a string, the map cannot match it and `condition` is the attribute to use. More generally, `condition` exists for logic that the structural fields cannot express. An expression that is constantly true, such as `true`, is rejected with a 400.

Both attributes are optional, as are the other two members of `match`: `audience` (String) and `subject_prefix` (String). A rule must still set at least one of `claims`, `condition` or `subject_prefix`, so either attribute in the table can meet the minimum. A `subject_prefix` counts only when it is more than a wildcard-only value like `*`. Setting `audience` alone falls short, and so does an `iss` entry in `claims` that equals the issuer's own `issuer_url`.